**Q: Our provisioning script reads the API key out of `configLibrary/` on a reference machine and pushes it to other devices and into our MDM profile. That should still be fine, shouldn't it?**

No, stop reading the key that way. Once Claude Desktop on third-party (3P) has encrypted a saved key, a tool that reads it from the `configLibrary/` files gets the encrypted value, which only the secure storage of the OS account that saved it can decrypt. Don't write that value into another device's files, a managed profile, or a bootstrap response.

Writing still works: a tool can put an unencrypted key into the `configLibrary/` files, and the app encrypts that key at the next launch where secure storage is available.